When Claude Code's PR Steward agent fixes a failing check or addresses review feedback on a GitHub pull request, the change lands directly on the pull request's branch as ordinary commits. To distinguish those commits from your own in the history, read the author and the committer. For a PR Steward fix, each of them is `Claude <noreply@anthropic.com>`.